The **Filter events** box finds events in the transcript of the Console session viewer for Claude Managed Agents, a tool available to Developers and Admins only. It matches on an event's ID, type, tool name or text, and each press of Enter steps between the matches. Once you have the right event, you can deep-link to it by appending this to the session URL, which is handy in an error report:

```
?event={event_id}
```